**Q: I've got a PNG sitting next to my notebook and want Claude to describe it via LlamaIndex. How do I get the file into a form the multi-modal class accepts?**

Load it with `SimpleDirectoryReader`, LlamaIndex's reader for local files. The Claude Cookbook "Multi-modal" notebook (published March 8, 2024) does this in Python for a sample image named `prometheus_paper_card.png`:

```python
from llama_index.core import SimpleDirectoryReader

image_documents = SimpleDirectoryReader(input_files=["prometheus_paper_card.png"]).load_data()
```

Despite the word "directory" in its name, the reader is given specific files here through `input_files`, a list of paths. Calling `.load_data()` produces the image documents, and that `image_documents` value is what you then pass to `AnthropicMultiModal`, LlamaIndex's class for sending images to Claude. Swap in your own PNG's path to use the same pattern.